A property manager's rent forecast has a tab whose name is two words long. A cell on another tab is supposed to pull the annual increase from it, but it shows `#VALUE!` instead of a number.

Anthropic's xlsx skill, in the anthropics/skills repository, lists this among its notes on openpyxl, the Python package it uses to write spreadsheet formulas. A cross-sheet reference is a formula that points at a cell on a different sheet. When the sheet's name contains a space, that name must be quoted in the reference. Unquoted, the reference evaluates to `#VALUE!`.

The skill's example of the correct form is:

```
='Assumptions Inputs'!$B$5
```

The single quotes wrap the sheet name `Assumptions Inputs`, followed by `!` and the cell address. The manager's formula needs its two-word tab name quoted in the same way.